**Branching safely on the spawn reason**

A DevOps contractor named Tomas drafts a script that starts a runner only for the handful of causes he recognizes and exits otherwise. The script is the `spawn-runner` hook, which the orchestrator runs for each spawn request in a Claude Code self-hosted environment (public beta on Team and Enterprise plans).

Three rules apply to `CLAUDE_RUNNER_SPAWN_REASON`, which needs Claude Code v2.1.318 or later on the orchestrator. Read it as `"${CLAUDE_RUNNER_SPAWN_REASON:-}"`, because it can be unset. Start the runner whatever the value is. Keep a default branch, because Anthropic can add values. Tomas rewrites the hook so the branches only change what gets logged:

```bash
case "${CLAUDE_RUNNER_SPAWN_REASON:-}" in
  runner_lost) echo "previous runner was lost" ;;
  *) echo "reason: ${CLAUDE_RUNNER_SPAWN_REASON:-unset}" ;;
esac
# submit the runner here, for every value
```